**If I let the hill-climbing loop run long enough, won't it eventually work down to the rare failures too?**

Don't count on it. When you hill-climb a Claude-powered app on an eval, each round's analyzer looks for the single behavior that most often costs the grade. That makes it worst-bucket-first, and it never reaches a tail of many small buckets that cost one or two cases apiece. This is called the long-tail problem.

The remedy is a one-shot breadth pass: draft minimal coverage for every uncovered dimension in parallel and apply it all at once. It fits when a root-cause categorization shows a dozen dimensions, each contributing at most 2 failures, none covered in the artifact you are tuning.